An online bookstore runs several agents, each pinned to a different Claude model, and wants all of them to recall shoppers' reading tastes between visits. The developer has a config file of model IDs and needs to check each one before building.

The recall comes from memory stores, a beta Claude Managed Agents feature that keeps text documents across sessions. These models are supported:

- Fable: `claude-fable-5-2`, `claude-fable-5-1`, `claude-fable-5`
- Mythos: `claude-mythos-5-2`, `claude-mythos-5-1`, `claude-mythos-5`, `claude-mythos-preview`
- Opus: `claude-opus-5-6`, `claude-opus-5-5`, `claude-opus-5`, `claude-opus-4-8`, `claude-opus-4-7`, `claude-opus-4-6`, `claude-opus-4-5-20251101`
- Sonnet: `claude-sonnet-5-6`, `claude-sonnet-5-5`, `claude-sonnet-5`, `claude-sonnet-4-6`
- Haiku: `claude-haiku-5-5`, `claude-haiku-4-5-20251001`

A gift-finder agent on `claude-haiku-4-5-20251001` and a review-writing agent on `claude-opus-4-8` both qualify. An agent pinned to an ID outside this list should move to one of the twenty listed models first.